# What comes back from a successful tag key lookup

A 200 response to `GET /v1/organizations/apps/project_tag_keys/{project_tag_key_id}` describes a single tag key that the organization set up in claude.ai. In the example response, the JSON has an `id`, a `key`, the timestamps `created_at` and `archived_at`, the fields `allow_any_value` and `allow_on_chats_and_sessions` (each set to true), and `"type": "project_tag_key"`. The Claude API calls this return type `BetaProjectTagKey`. It comes from Get Project Tag Key, part of the project tags Admin API that eligible Claude Enterprise organizations can use in beta.